# Worked example: One contract turn with Claude in Microsoft Office

This example follows a lawyer through one negotiation round, using capabilities that Anthropic describes in "Claude for the legal industry." MCP connectors are the links that bring matter documents and records into Claude.

**1. The request arrives.** In Outlook, Claude triages incoming matter work. It flags contract requests, drafts responses and schedules follow-ups.

**2. The lawyer gathers background.** With the iManage connector, Claude has permission-bound, auditable access to matter history, documents and institutional knowledge, with no bulk export or custom integration. A team on NetDocuments can have Claude retrieve documents and draft from its precedents, within the organization's permissions and governance policies. Ironclad answers plain-language questions over the contract repository and workflows, scoped automatically to each user's permissions.

**3. The redline happens in Word.** Claude skills, which are reusable instructions encoding a team's playbooks and standards, handle drafting, redlining and clause-by-clause comparison against those playbooks. Every change is tracked and its reasoning explained, and fallback language comes from approved playbooks.

**4. The structure is checked.** Definely gives live, deterministic access to contract structure, so Claude can resolve definitions, validate cross-references, map dependencies and run structural diffs.

**5. The draft goes out.** Skills scrub internal comments before the counterparty sees the draft. Claude carries context across Word, Outlook, Excel and PowerPoint, so the redline needs no re-explaining when it becomes an Outlook cover note, an Excel closing checklist or a PowerPoint board summary.

**6. Signature.** Skills run a final formatting check on the execution copy. Docusign orchestrates agreement workflows from drafting through signature and post-signature management, and surfaces key terms such as renewal dates and obligations.